Kepler Finance divides the work of answering an analyst's question between Claude and Kepler's retrieval layer. Claude interprets the question against the entire corpus and reconciles differences in terminology across companies and time periods. The retrieval layer then pulls figures from verified SEC filings, computes the result and assembles it into the desk's Excel template. There, a single click lets the analyst trace each number back to its exact line item, highlighted in the source document.